**Do I reuse my Anthropic API key for the Google Cloud action URL call?**

I moved my Create Action URL request for user profiles from `api.anthropic.com` to Google Cloud (Anthropic managed) and left the auth line alone. I figured the same key goes everywhere.

**Answer:** Change the auth line. Both platforms use an `Authorization: Bearer` header for this Claude API endpoint, but the token differs. A request to `api.anthropic.com` carries your API key:

```bash
-H "Authorization: Bearer $ANTHROPIC_API_KEY"
```

A request on Google Cloud (Anthropic managed), sent to `claude.googleapis.com`, carries an access token printed by `gcloud`:

```bash
-H "Authorization: Bearer $(gcloud auth application-default print-access-token)"
```

The `{"action": {"type": "enroll_end_user"}}` body is identical in both cases.